**Same button, two cloud starting points**

An admin on Claude Models on Google Cloud (Anthropic managed) enters the Claude Console from Google Cloud. One on Claude Platform on AWS signs in to the Console from AWS, holding the **Admin** role. From there both go to https://platform.claude.com/settings/grants, the Grants or Programs page. To reach the portal where the **Platform Zero Data Retention terms** are accepted, they click **Open Verification Portal**.